To find out which files belong to a particular Claude Managed Agents session, a Ruby developer uses the files namespace of the client and narrows the listing to that session. Two things go into the request: the session's ID and the `managed-agents-2026-04-01` beta. In the Ruby SDK these map to the `scope_id` and `betas` keywords of `client.beta.files.list`.

```ruby
files = client.beta.files.list(
  scope_id: session.id,
  betas: ["managed-agents-2026-04-01"]
)
```